A region that serves Claude's Messages API on Amazon Bedrock does not necessarily host managed agents: `us-west-1` and `eu-west-3`, for instance, have the former only. Agents can run in `us-east-1`, `us-east-2`, `us-west-2`, `ca-central-1`, `sa-east-1`, `eu-central-1`, `eu-north-1`, `eu-west-1`, `eu-west-2`, `ap-south-1`, `ap-southeast-1`, `ap-southeast-2`, `ap-northeast-1`, and `ap-northeast-2`. Those are the 14 regions where Claude Managed Agents is available on Amazon Bedrock.